When WSL picks up the Windows copy of Node.js, an npm-installed Claude Code can fail to start. The giveaway is in the paths: if `which node` or `which npm` returns something under `/mnt/c/`, the shell is reaching Windows binaries, whereas Linux ones start with `/usr/`. This situation is the likely cause when `claude` prints `exec: node: not found`. Installing Node on the Linux side, either with `nvm` or with the distribution's own package manager, fixes it. The diagnosis holds for `npm install -g` inside WSL and not for Claude Code's native installer.